# Errata for an internal slide deck on Claude Platform

The deck from our lunch session on document workflows contained five mistakes. Corrections follow.

**Slide 3** said that a document must be sent again with every request. The Files API removes that step: upload the file once, then refer to it by `file_id` in later requests.

**Slide 4** called the Files API upload-only. It also downloads files, namely those created by skills or by the code execution tool.

**Slide 6** described PDF handling as text extraction and merged it with Citations. These are two features. PDF support is about input, letting Claude read text, pictures, charts and tables in the PDFs you send. Citations is about output, making Claude's answers about your documents cite the exact passages that support each claim.

**Slide 9** showed a single checkmark for zero data retention (ZDR) and HIPAA readiness across the whole platform. Eligibility is documented one feature at a time. What holds for one feature says nothing definite about another, so the Files API, PDF support and Citations each have to be checked individually.

**Slide 11** listed the Admin API as the only interface for administration and governance. Claude Platform has three: the Admin API, the Usage and Cost Analytics API and the Compliance API.